Ingrid maintains several open-source libraries from her Mac, and she lets Claude Code run shell commands in its sandbox. Her worry is that a command might write something to one of her public repositories before she has looked at it.

Claude Code 2.1.361 (January 6, 2027) added a permission rule for this, named `WriteToRepository`. It works with the macOS sandbox and governs what commands write to five hosting services: GitHub, GitLab, Bitbucket, Gitea and Forgejo. The rule can make Claude Code ask before such a write, or deny it. For public repositories it looks like this:

```
WriteToRepository(*, visibility:public)
```

Ingrid uses it to be asked first, since she does want some writes to go through after review. A colleague who wants none at all would use the same rule to deny them. The rule was added for the macOS sandbox specifically.